A dog grooming franchise has a booking assistant whose Java code sets its standing instructions with `.system(policyText)`. The text is long and never changes, so the developer wants it marked for reuse, yet finds nowhere on that call to attach a marker.

The feature is prompt caching on the Claude API, and the obstacle is the overload. In the Claude Java SDK, `.system(String)` cannot carry cache control. A system prompt meant to be cached has to be passed as a list of `TextBlockParam` through `.systemOfTextBlockParams(...)`, where a block can hold a `CacheControlEphemeral` marker:

```java
.systemOfTextBlockParams(List.of(
    TextBlockParam.builder()
        .text(policyText)
        .cacheControl(CacheControlEphemeral.builder().build())
        .build()))
```

This call takes the place of `.system(policyText)` on the `MessageCreateParams` builder. Both `TextBlockParam` and `CacheControlEphemeral` are imported from `com.anthropic.models.messages`. To verify hits afterward, check `response.usage().cacheReadInputTokens()`.